Priya, a technical writer, sends Claude off to audit a large set of help articles while she edits elsewhere. Claude keeps pausing for approval to save its rough notes, and those throwaway files clutter her project folder afterwards.

A Claude Code background session, the kind dispatched from agent view (in research preview), already has a place for such files. Its scratch directory is `~/.claude/jobs/<id>/tmp/`, where `<id>` identifies the session. Claude's `Write` and `Edit` tool calls in that directory don't prompt for permission, so notes saved there don't leave the session waiting on her.

Priya adds a line to her prompt asking Claude to keep its working notes in `$CLAUDE_JOB_DIR/tmp`, which is the same directory. One caution applies: the directory is removed when the session is deleted. The finished audit therefore belongs somewhere else, or she must copy it out before deleting the session.